Statement Auditor, the managed-agent template in Anthropic's anthropics/financial-services repository that audits LP (limited partner) statements, treats the generated statements it receives as untrusted. The reason given is that the upstream system producing them is out of scope. The template handles them with three-tier isolation, in which each tier has its own tools and connectors. Those tiers are `statement-reader`, `reconciler` / Orchestrator, and `flagger`.